The advisor's `model` field has just two valid values when a Claude Managed Agents (beta) agent runs on Claude Fable 5.2 or Claude Mythos 5.2: `claude-fable-5-2` and `claude-mythos-5-2`. The advisor is the model that the primary thread consults mid-turn for guidance. Any other value, `claude-opus-5-6` included, makes an invalid pairing, which returns a 400 when the agent is saved. When moving an agent to either model, update the advisor too:

```json
"advisor": {"type": "enabled", "model": "claude-fable-5-2"}
```